At a university IT office, Devon built an alert that posts "upload refused" whenever the plugin publishing job receives HTTP 403. Colleagues complain that the message tells them nothing further.

The job uses Create Plugin in the Plugins API (`POST /v1/organizations/plugins`), authenticated with an Admin API key that has the `write:plugins` scope. One specific error code of this endpoint has HTTP status 403: `sandbox_egress_restricted`. It appears as the value of `error.details.error_code` in the response body. Devon can add that field to the alert, so that readers see when this particular code was returned. The alert should also cope with other failures, because the endpoint can return the general HTTP errors too.

Only Claude Enterprise organizations can call the Plugins API. It is not offered to Claude Platform (Claude Console) organizations, or where HIPAA readiness is enabled.